# Decision guide: Anthropic-hosted or self-hosted environments for Claude Code cloud sessions

Claude Code cloud sessions run on cloud infrastructure in one of two places. The default is an isolated, Anthropic-managed VM, which carries out the session's shell commands and file edits. The alternative is a self-hosted environment: your organization routes sessions there, and they run on infrastructure you own.

| Question | Anthropic-hosted | Self-hosted |
| - | - | - |
| Where do commands and edits run? | In an isolated VM that Anthropic manages | On your infrastructure, where isolation and network egress are your deployment's responsibility |
| How does git authenticate? | Git credentials and signing keys stay outside the sandbox, and a proxy authenticates for the session with scoped credentials | Your deployment supplies the git credentials |
| Are network secrets available? | Yes | No |

Network secrets are keys that you add to a cloud environment, the saved configuration for network access, environment variables, and setup scripts. They are kept outside the sandbox and joined to matching requests after the requests leave the session.

**Stay with Anthropic-hosted environments** if your tasks depend on network secrets, or if you want the proxy to handle git authentication.

**Route sessions to a self-hosted environment** if they should run on your own infrastructure and you are prepared to take on isolation, egress, and git credentials.

Self-hosting also makes runner versions your organization's concern. On a self-hosted runner with Claude Code before v2.1.246, **Rewind to here** fails with "Can't rewind to this message" for every message but the newest. The remedy is for whoever operates the organization's runners to upgrade them.